Doing for automation what Lovable did for website creation, in one founder's account of Lovable, is the stated aim behind the CodeWords workflow automation platform. The goal is for anyone to be able to build an automation, including from WhatsApp and for personal productivity, time management or work-related needs. That ambition to be known for accessible automation was set out by Agemo co-founder Aymeric Zhuo.